**Q: How do I control Claude Desktop updates across a fleet?**

Two MDM keys do it, and both were in the baseline managed configuration listed under Claude Desktop v1.3036.0 (2026-04-16). An MDM key is the setting name that you deploy through a plist or the registry. `disableAutoUpdates` is a boolean that blocks auto-updates. `autoUpdaterEnforcementHours` is an integer that sets the auto-update enforcement window. Choose by goal: set `disableAutoUpdates` to `true` when the app shouldn't update itself, and give `autoUpdaterEnforcementHours` a whole number when what you want to define is the enforcement window for auto-updates.